**I run Claude Code in Emacs `eat` and want synchronized output. Is `CLAUDE_CODE_NO_FLICKER` the variable for that?**

No, that one switches Claude Code to fullscreen rendering. You want `CLAUDE_CODE_FORCE_SYNC_OUTPUT`, which leaves the renderer as it is:

```bash
export CLAUDE_CODE_FORCE_SYNC_OUTPUT=1
claude
```

A value of `1` force-enables synchronized output, the terminal feature known as DEC private mode 2026, on terminals that support it but aren't auto-detected. Emacs `eat` fits that description: it implements BSU/ESU, yet it doesn't answer the capability probe. If you run Claude Code under tmux, skip the variable, because it has no effect there.